Just as a good leader sets stretch goals for their people, Rakuten prepares "stretch tasks" whenever a new Claude model arrives. That comparison came from Yusuke Kaji, Rakuten's General Manager of AI for Business, who called trying out a new model a "new quest." By July 2026 he had been through nearly a dozen Claude launches, progressing from shipping production software with Claude Code to building custom Claude Managed Agents for Rakuten's teams.